**Your own server certificate on an MCP tunnel with several hosts**

Your own server certificate is one that you issue for a Claude Enterprise MCP tunnel instead of having the setup component issue it. With such a certificate on several Docker Compose hosts, you renew your server certificate on each host. This differs from a setup-issued certificate, which only the first host (the one set up first) renews and which is then copied to the added hosts.